**Can a user message carry my system note past a blocked session?**

*A Claude Managed Agents session is idle with `stop_reason: requires_action`. Sending `system.message` by itself bounced, so I thought I'd attach it to a `user.message` to get it through. Reasonable?*

Ordinarily that is rejected too. The `requires_action` stop reason means the session is blocked on a `user.custom_tool_result` or a `user.tool_confirmation`. Until those pending tool events are resolved, a `system.message` is refused when it arrives alone or alongside a `user.message`. It is accepted in that state only when it trails a tool result event within the same request, so list the tool result first and the system note after it. One exception applies: with async tools, a `system.message` can also follow a `user.message` in the same request.